# Questions and answers: retrying from middleware in the Anthropic PHP SDK

Middleware in the Anthropic PHP SDK is code that surrounds each HTTP request to the Claude API. It receives the request and `$next`, a closure that runs the remaining middleware and sends the request.

**Can middleware resend a request by itself?**
Yes. Calling `$next` more than once sends follow-up requests, and a custom retry is a typical use. This callable is the single-call baseline:

```php
use Psr\Http\Message\RequestInterface;
use Psr\Http\Message\ResponseInterface;

$forward = function (RequestInterface $request, \Closure $next): ResponseInterface {
    return $next($request);
};

$client = new Client(requestOptions: ['middleware' => [$forward]]);
```

**Can it hand the retry to the SDK instead?**
Throw `Anthropic\Core\Exceptions\RetryableException`. The SDK tries the attempt again, and if no retries remain, the caller gets the exception in its original form.

**What happens to other exceptions?**
They reach calling code as thrown, with one more special case: anything implementing PSR-18's `ClientExceptionInterface` counts as a connection error and shows up as `APIConnectionException`.

**Is a second `$next` call still authorized on a cloud platform?**
It is. The SDK refreshes access tokens and signs or authorizes cloud requests in the innermost `$next`, so signing follows any edits you made and is repeated for every call.

**How do the two kinds of retry relate?**
Middleware lives inside the SDK's retry loop and starts over on each HTTP attempt. A middleware with its own retry logic runs that logic again whenever the SDK retries.